# Decision guide: managed Code Review or claude-code-action

A repository can get Claude pull request (PR) reviews in two ways: through the managed Code Review service, or through the claude-code-action running in your own CI.

**Choose managed Code Review when speed of setup matters most.** It is the fastest start. An Owner of your Claude organization enables the service and selects the repositories it covers.

**Choose the claude-code-action when you need control.** It is the right option if you must control the pipeline or want API calls routed through your own cloud agreement. Where needed, model calls can go through Amazon Bedrock, Google Cloud's Vertex AI, or Microsoft Foundry.

**Check which comment behavior you expect**, because mentioning Claude on a PR does different things in each:

| Setup | Comment | Result |
|---|---|---|
| claude-code-action | Tag `@claude` on a review comment | Claude addresses the comment and pushes the fix |
| Managed Code Review | `@claude review` | Claude performs a fresh review |

The fix loop in the first row can be triggered by a reviewer or by the author, and the PR thread keeps both the request and the resulting change. That loop runs through the claude-code-action, so a team that wants Claude to push fixes from comments needs the action.

**Prepare the same groundwork either way.** Before Claude joins the review loop, have these ready:

- an up-to-date `CLAUDE.md`, which the review reads
- defined subagents
- skills, if the review passes are meant to enforce written policies
- the Claude integration installed on the repository, in one of the two forms above
- branch protection that requires a code owner's approval